**Parameter deprecation, alongside model deprecation**

Parameter deprecation is the second kind of deprecation on the Claude API, next to the deprecation of models. Anthropic applies it occasionally, to request parameters that no longer apply to current models. Two consequences can follow. A newly released model may reject the deprecated parameter, and a new API version may remove the parameter for every model. `temperature`, `top_p` and `top_k` are examples: API version `2026-10-21` removes them.